# Code review: a user administration helper (Anthropic Python SDK, beta)

The submitted helper uses the beta `client.beta.organization` namespace of the Anthropic Python SDK. Its stated purpose is to take a user out of one workspace and sign that user out.

```python
def leave_workspace(client, user_id, workspace_id):
    org = client.beta.organization
    org.workspaces.members.remove(workspace_id, user_id)
    org.users.remove(user_id)
```

**Comment 1: the IDs are passed incorrectly.** The signature is `remove(user_id, *, workspace_id)`. Nested organization methods with two IDs take the child positionally and the parent as a keyword-only argument. A habit from `list` and `add` may explain the slip, since those accept the parent ID positionally. This method sends DELETE /v1/organizations/workspaces/{workspace_id}/members/{user_id} and returns `MemberRemoveResponse`. Its siblings on that path, `retrieve` (GET) and `update` (POST, with `**params`), follow the same argument rule and return `BetaWorkspaceMember`.

**Comment 2: `users.remove` is the wrong operation.** It removes the organization user through DELETE /v1/organizations/users/{user_id} and returns `UserRemoveResponse`. Signing out is `users.sign_out(user_id)`, which sends POST /v1/organizations/users/{user_id}/sign_out and returns `BetaOrganizationUser`.

**Comment 3: consider looking up the user first.** `users.retrieve(user_id)` sends GET /v1/organizations/users/{user_id} and returns `BetaOrganizationUser`. If the helper grows, `users.update(user_id, **params)` is a POST to the same path with the same return type, and `users.list(**params)` is GET /v1/organizations/users, returning `SyncPage[BetaOrganizationUser]`.

Revised version:

```python
def leave_workspace(client, user_id, workspace_id):
    org = client.beta.organization
    org.users.retrieve(user_id)
    org.workspaces.members.remove(user_id, workspace_id=workspace_id)
    return org.users.sign_out(user_id)
```